**Why some cloud sessions are missing in VS Code**

Someone who has cloud sessions on claude.ai for several repositories may see only part of them in the Claude Code VS Code extension. The cause can be the open folder: when it's a GitHub repository, the list is limited to that one repository's sessions. This narrowing applies to the **Cloud** tab (the **Web** tab before v2.1.333) in Session history and the sessions list, which is used for resuming cloud sessions when you're signed in with a claude.ai subscription.